**Tracing a cache miss in a long Claude API prompt**

When a long prompt misses the prompt cache, a developer has a lot of text in which the cause could lie. The Claude API can report the number of tokens that missed the cache, and Anthropic says this takes the guesswork out of finding that cause. The token count comes in addition to a reported reason for the miss. Both belong to cache diagnostics, a public beta dated May 13, 2026.